**Why Claude asks before each web search in Claude for Government**

A Claude Desktop user in a Claude for Government deployment asks for something that needs the web, and the search doesn't go out right away. Claude first rewrites the query as a generic, de-identified request and displays its exact wording, and the query is sent only after the user approves it. This is the default behavior for every query. The setting behind the approval step is **Require approval for each search**, which starts out switched on.